**Still receiving safety_event from some Claude Code sessions**

*Q: I heard `claude_code.safety_event` was discontinued, yet our Amazon Bedrock users on v2.1.310 keep sending it while other sessions stopped. Is something misconfigured?*

That behavior is expected. On Claude Code v2.1.307 through v2.1.311, a session quits emitting this OpenTelemetry event when it next refreshes its feature flags. Sessions that never fetch feature flags can go on sending it, and that includes those on Amazon Bedrock, Google Cloud's Agent Platform and Microsoft Foundry.

From v2.1.312 onward the event isn't sent at all, and no setting enables it. To track refused tool calls, rely on the `claude_code.tool_decision` event instead.